# How to set up Opus 5.6 and fast mode for Claude Code on Google Cloud

These steps reflect Claude Code 2.1.354 (December 21, 2026) on Google Cloud's Agent Platform (Vertex).

1. **Check the region.** The release made Opus 5.6 and Sonnet 5.6 use whichever region was set for the 5.5 models. Where that region lacked them, Claude Code stayed on 5.5. To give the new models a region of their own, set `VERTEX_REGION_CLAUDE_5_6_OPUS` or `VERTEX_REGION_CLAUDE_5_6_SONNET`.

2. **Turn on fast mode deliberately.** Fast mode for Opus 5.6 arrived on Agent Platform and on Claude Models on Google Cloud (Anthropic managed). In the terminal on Agent Platform, `/fast` was changed to switch the session to Opus 5.6 where that model can run fast.

3. **Search your `--settings` for this entry:**

   ```json
   "fastMode": true
   ```

   Opus 5.5 ignored it on Agent Platform. From this release it ran Opus 5.6 fast there at double the price in the `global`, `us` and `eu` regions, and `-p` runs showed no notice.

4. **Look at which model a new session shows.** New terminal and VS Code sessions with fast mode on were changed to remain on Opus 5.5 where Opus 5.6 can't run fast. Pick Opus 5.6 in the model menu to switch.

5. **Review skills and commands.** One that declares `model: opus`, `sonnet` or `haiku` began using the session's version of that family. A session on Opus 5.6 therefore runs a `model: opus` skill on Opus 5.6. Amazon Bedrock and Microsoft Foundry received the same change.